**Running `@modelcontextprotocol/server-filesystem` by hand**

`@modelcontextprotocol/server-filesystem` is the package for the Filesystem Server, a local Model Context Protocol (MCP) server that requires Node.js 24 or later. Running it manually in a command line shows whether it produces errors outside Claude Desktop, which helps when it does not show up in the app. Replace `username` as you did in `claude_desktop_config.json`.

macOS/Linux:

```bash
npx -y @modelcontextprotocol/server-filesystem@2.4.1 /Users/username/Desktop /Users/username/Downloads
```

Windows:

```powershell
npx -y @modelcontextprotocol/server-filesystem@2.4.1 C:\Users\username\Desktop C:\Users\username\Downloads
```